A help-desk widget for a furniture shop shows Claude's reply as it is typed out, then saves the complete reply to the ticket history. The developer has been gluing fragments together by hand to rebuild the full response.

`messages.stream()`, the recommended streaming helper in the Claude API Python SDK, already does that bookkeeping. It accumulates state as the response arrives and exposes two things: `text_stream`, which yields the text in chunks, and `get_final_message()`, which returns the accumulated message.

```python
with client.messages.stream(
    model="claude-opus-5-6",
    max_tokens=64000,
    messages=[{"role": "user", "content": "How do I level a wobbly table?"}]
) as stream:
    for text in stream.text_stream:
        print(text, end="", flush=True)
    message = stream.get_final_message()
```

The loop feeds the live widget, and `message` goes into the ticket history. One request covers both jobs, and the hand-written reassembly code can be removed.